It is late in the evening, and an investment banking associate still needs a valuation slide and a table of peer multiples for tomorrow's client meeting. Her managing director will decide the story and the price range, but someone has to build the pages.

Claude for Financial Services, from Anthropic, builds pitch books, comps tables (comparisons with peer companies), and CIMs (confidential information memorandums) directly in PowerPoint and Excel. Claude assembles the analysis and formatting, while the banker controls the narrative and valuation calls.

Anthropic's sample prompt shows how a request looks. It begins, "Build a valuation summary slide for the Meridian acquisition using the attached CIM and peer financials." It goes on to ask for EV/Revenue and EV/EBITDA multiples, a DCF at 10-12% WACC, and precedent transactions, formatted for the bank's standard pitch book template in PowerPoint.